**Q: Someone told me nearly all of League's code is now written by AI. Accurate?**

That matches Anthropic's case study on League. It reports that the share of League's code that is AI-authored climbed from roughly 70% to 98% in the four months after the Accelatron, a 48-hour backlog-to-production event League held in March. League tracks the figure on its engineering metrics platform. The case study also gives a throughput number: League's engineers merged roughly two to three times as many pull requests per week as they did before the company-wide Claude rollout.